**Q: .NET dev. I call `thread.SendStreaming(...)` early to get Claude working, do other setup, and read the result later. Why isn't that saving any time?**

Calling the method doesn't send anything yet. In the C# SDK's helper for message threads (the Claude API beta that uses the `message-threads-2026-08-12` header), the request leaves your process at the moment you begin reading the stream, for example when you enter `await foreach`. All of your setup work runs before the API has seen the turn. To overlap the two, begin reading the stream first. Read it through to `message_stop` so the helper records the response. If you stop sooner, dispose of the enumerator to free the thread; exiting `await foreach` does that for you.